# Design Note: Tool and Platform Choices for a Claude Managed Agents Research Agent

**Goal.** Build an agent that gathers material on a topic, processes it, and passes results to an outside service. The proposed base is Claude Managed Agents, the pre-built harness that runs Claude autonomously in managed infrastructure.

**Tool coverage.** The harness supplies four kinds of built-in tools: Bash, file operations, web search and fetch, and MCP servers. Gathering relies on web search, plus fetch for pulling content from URLs. Processing uses Bash and file operations. If some sites turn out to be unhelpful, the web tools accept an optional domain blocklist, and an allowlist is available as the alternative.

**External service.** The link to an external tool provider goes through an MCP server, which is listed in the agent definition together with the model, system prompt, tools and skills.

**Features with separate access.** MCP tunnels and dreaming are in a more limited research preview within the beta. This design does not depend on them. Should a later version need either, someone must first request access at https://claude.com/form/claude-managed-agents.

**Model and platform.** No model choice avoids beta status, because Managed Agents is in beta on every model. The same holds for all four platforms:

| Platform | Status |
| --- | --- |
| Claude API | Beta |
| Amazon Bedrock | Beta |
| Claude Platform on AWS | Beta |
| Claude Models on Google Cloud (Anthropic managed) | Beta |

Some features and session behavior on the last three differ from the Claude API, so the design should be checked against the chosen platform.